**Path names versus orchestration patterns in the Zoom plugin**

Looking up the correct method and path for a Zoom Docs endpoint is a different job from learning how to orchestrate calls, and the Zoom plugin in Anthropic's knowledge-work-plugins repository gives each job its own place. Orchestration patterns live in the rest-api skill's `../examples/` directory, which should not be treated as canonical for path names. For discovering endpoints there is an inventory generated from the official Zoom API Hub `paths` object, and that inventory is the reference file `zoom-docs.md`.